Users of a Claude Agent SDK application sometimes see a shortened version of what a subagent found. This happens because the parent agent, which delegated the subtask, receives the subagent's final report and is free to summarize it in its own reply. When the exact text matters, such as a code review whose findings should appear unchanged, request a verbatim copy from the parent. That request belongs in the main `query()` call, either in its `prompt` parameter or in its `systemPrompt` option.